**A successful batch result that isn't finished**

*Odd one: we combine Resumable Messages with Claude's Message Batches API. I always took `succeeded` to mean the answer is complete, but one turn seems to have stopped midway. Did I misread it?*

That reading doesn't hold when Resumable Messages is in use. In that case, a batch result whose type is `succeeded` can represent a turn that is paused, not one that has finished. Your result handler should check each succeeded result for a pause and, where it finds one, resume the turn.

Timing matters too. A paused turn has a resumption token, and that token can expire soon after the Message Batch ends. Run the pause check and resume promptly once the batch's `processing_status` becomes `ended`.